Marta maintains a PAC (proxy auto-configuration) script that sends different hosts to different proxies. The Claude Desktop window obeys it host by host, but during coding sessions, web fetches and plugin installs all arrive at the same proxy.

That is expected in Claude Desktop on 3P. Sessions are run by the agent, the Claude Code engine, which sends its own traffic through the one proxy resolved for the inference endpoint (the gateway URL or provider endpoint). This covers inference, its remote MCP connections and, in Code sessions, its web fetches and plugin installs. Per-host PAC rules are not re-evaluated inside the agent.

GitHub gets special handling. For a local Code session, the app asks the PAC script about GitHub's hosts and adds to `NO_PROXY` GitHub hosts that the script sends direct, by the rule defined for `egressProxyPacUrl`. For other hosts, Marta should plan around a single proxy.